At a design agency, the junior account manager always ends up typing minutes and misses half the discussion. The team also sketches schedules aloud that someone has to draw up later.

Claude Meetings, in beta from Anthropic, addresses both. Claude joins the call as a participant and writes the notes and action items, so no one on the call has to. It also works live with the team to build docs, whiteboards or other artifacts, and teammates on the invite can refine them. To start, someone asks. In Anthropic's example, "Claude, start a doc for this plan" produces a write-up of what has been said so far, which teammates can edit while the talk continues. When timelines come up, someone asks Claude to put them on a whiteboard, and the team works on the schedule alongside the doc.